**Code review: a script that summarizes hillclimb results**

This JavaScript fragment comes from a script that builds a custom results page for an eval hillclimb in the Claude API skill, the workflow that scores a new variant of an app each round. The variables and the `esc` escaping helper belong to the script.

```js
const mean = attemptScores.reduce((a, b) => a + b, 0) / attemptScores.length; // errored or truncated = 0
const costCell = "$" + (cost ?? 0);
const scoreCell = mean > baselineMean ? `<b>${esc(mean)}</b>` : esc(mean);
const detail = `<pre>${esc(transcriptText)}</pre>`;
```

**Line 1.** Errored and truncated attempts are averaged in as zeros. They belong in a count printed beside the mean and never inside it. Take the mean the way the report builder does, per case over status-ok reps (repeated runs of a case) and then over cases, so the page agrees with `report.html`.

**Line 2.** A missing cost becomes `$0`, which reads as a free run. A cost that could not be computed is written as "not measured":

```js
const costCell = cost == null ? "not measured" : esc("$" + cost);
```

**Line 3.** Any increase turns bold, however small. Only changes that clear noise get bold or colour. The cell also omits its qualifier: the interval, or the words "within noise", has to appear next to the score.

**Line 4.** Escaping is right, but the full transcript should not be inline. Inlined transcripts, tool results and large artifacts multiply by cases x reps x rounds, and the file balloons. Replace this with a link. The only thing shown inline is the artifact that the grade depends on, and a side-by-side transcript view waits until the user asks for it.